**`report-tracker.py`: a PostToolUse audit hook**

`report-tracker.py` is a hook script in the Claude Cookbook's chief of staff agent (published September 12, 2025), built on the Claude Agent SDK for Python. It is registered for PostToolUse, so it runs after a Write or Edit call completes. When the agent creates or changes a report in `chief_of_staff_agent/output_reports/`, the hook records that in `chief_of_staff_agent/audit/report_history.json`. The configuration lives in `.claude/settings.local.json`, which the example loads with `setting_sources=["project", "local"]`.

```json
"hooks": {
  "PostToolUse": [
    {
      "matcher": "Write",
      "hooks": [
        {
          "type": "command",
          "command": "$CLAUDE_PROJECT_DIR/.claude/hooks/report-tracker.py"
        }
      ]
    },
    {
      "matcher": "Edit",
      "hooks": [
        {
          "type": "command",
          "command": "$CLAUDE_PROJECT_DIR/.claude/hooks/report-tracker.py"
        }
      ]
    }
  ]
}
```